Terminal-Bench 3.0 scores from Anthropic's Claude Managed Agents runs are raw pass rates over 148 attempts per model, and a single run swings by 5 to 11 points. They cannot be compared with the public Terminal-Bench leaderboard. Nor do they line up with the Claude Opus 5.5 system card, whose Terminal-Bench 4.0 results come from Claude Code at `max` effort.